Ravi asked Claude Code to split a large dependency review among helper agents, and Claude replied that the code can't start a subagent. He is in Code Mode, the experimental feature in which Claude writes JavaScript that makes tool calls and the `REPL` tool runs it. Last week he added a rule to `~/.claude/settings.json` so that he could approve each piece of code before it starts:

```json
{
  "permissions": {
    "ask": ["REPL"]
  }
}
```

That rule is the thing to change. When an `ask` rule for `REPL` is in place and Claude reports that the code can't start a subagent, the fix is to remove the rule. Ravi deletes `REPL` from his `ask` list, which means he no longer gets that approval prompt for each piece of code.